Tasked with adding protections to an internal coding tool, a platform developer assumes each action will need another call to a large model to judge whether it is safe. Block does much of this differently. Bradley Axen, Block's Head of AI Capabilities, said in an October 8, 2026 interview with Anthropic that the company tries to take as much as possible out of the model loop, so that checks run with no need for the model to be involved. Many of Block's security guardrails are, in his words, "really cheap, efficient checks," and Block builds them into the interfaces that people use for their work. Some are as simple as a regex, meaning a text-matching pattern. Axen added that smaller classifiers are increasingly part of the picture as well.